`.claude/hillclimb/<flow>/` is the flow directory of a Claude API skill eval, and both of the skill's report builders read it. They are `build-report.mjs`, the full viewer, and `build-report-lite.mjs`, the lite one, both under `shared/evals/report/`. Each writes the same `trajectory/scores.tsv`. The report they build is the deliverable of the eval, and a hand-rolled HTML index is not to be written in its place. What is on disk decides which builder runs.